**Migration checklist: MCP tunnel Helm chart 1.x to 2.x**

Anthropic's Helm chart installs the stack for MCP tunnels on Claude Platform, a research preview feature. A release that started on chart 1.x needs two preparations before it moves forward, one in `values.yaml` and one in the Claude Console.

1. **Move the tunnel ID.** Starting with chart 2.0.0, the ID lives at `tunnel.id` and no longer at `api.wif.tunnelId`. Copy the `tnl_...` value to the new key and delete the old key. Forgetting to set `tunnel.id` does no harm, because the setup component, the Helm hook that provisions the tunnel's credentials, picks up the ID saved in the `mcp-tunnel` Secret when it runs again. The explicit move is still worth making so that the file describes the deployment accurately.

   ```yaml
   tunnel:
     id: tnl_...
   ```

2. **Change the federation rule's scope.** In the Console, edit the Workload Identity Federation rule so that its scope reads `workspace:manage_tunnels` in place of `org:manage_tunnels`.

3. **Upgrade with a pinned version and a full values file.**

   ```bash
   helm upgrade mcp-tunnel \
     oci://us-docker.pkg.dev/anthropic-public-registry/charts/mcp-tunnel \
     --version 2.1.0 \
     -n mcp-tunnel \
     -f values.yaml
   ```

   The `--version` flag belongs on every `helm upgrade`, since it stops an unplanned jump to a later chart. Supplying a complete `values.yaml` is preferred to `--reuse-values`, whose reliance on Helm's deep merge can quietly keep routes that were deleted. The same command later serves for everyday edits to routes, replica count or NetworkPolicy.